A publishing house wants a live copy of its editors' conversations with Claude so that good drafting techniques can be collected for a style handbook. The developer has no wish to block anything.

For a Claude Enterprise organization, Inference hooks can do this, and the feature is available only to such organizations. Anthropic posts a frame, the request body carrying the transcript, to the organization's server for each governed request. An always-allow archive returns `{"action": "allow"}` unconditionally and persists the frame after responding. In Python, this method goes in an `http.server` `BaseHTTPRequestHandler` subclass:

```python
def do_POST(self):
    frame = self.rfile.read(int(self.headers.get("Content-Length", 0)))
    verdict = b'{"action": "allow"}'
    self.send_response(200)
    self.send_header("Content-Type", "application/json")
    self.send_header("Content-Length", str(len(verdict)))
    self.end_headers()
    self.wfile.write(verdict)
    save_frame(frame)  # your own storage function
```

This sketch accepts unsigned requests too, so signature verification needs adding before enforcement is turned on.